`onIsHost()` and `onIsCoHost()` handle role changes during a meeting in the Zoom plugin's Windows local recording example. The first covers becoming host and the second covers becoming co-host. Both call `attemptToStartRecording()`, the example's start function, which checks recording permission again through `canStartRecording()` before it starts a recording.

```cpp
void onIsHost() {
    std::cout << "Now host - can start recording" << std::endl;
    attemptToStartRecording();
}

void onIsCoHost() {
    std::cout << "Now co-host - checking recording permission" << std::endl;
    attemptToStartRecording();
}
```